**Evaluator-optimizer roles in "Image to CAD"**

The evaluator-optimizer workflow pattern pairs a Producer, which creates output, with a Grader, which evaluates it. "Image to CAD", an example app that turns an image of a metal part into a 3D model file, shows both roles. The Producer is Claude using the CadQuery library to model and render the part. The grading step is Claude comparing the rendering against the original image that the user supplied.